**The `advisor_tool_result` block and encrypted advice**

In a Messages API response, an `advisor_tool_result` block carries the guidance that the advisor model gave the executor model through the beta advisor tool. Look for it in `content`, which the C# and Go SDKs spell `Content`. Whether you can read it depends on the advisor. With `claude-opus-5-6`, the advice is encrypted: the executor can read it, but your application can't. Choosing `claude-opus-4-8` as the advisor gives you advice that you can read yourself.